Suppose Claude Code proposes a set of auto mode environment entries and one bucket name in it is wrong. The review step is all or nothing: you take the entire draft or throw it away. The way to fix an individual entry is to open `~/.claude/settings.json` after saving and change it there. This is how the draft from `/auto-mode-setup` is handled, which appears once the command's background scan has finished.